Six tasks in data analysis each have their own slash command: answering ad-hoc questions (`/analyze`), profiling a dataset (`/explore-data`), writing optimized SQL (`/write-query`), making Python visualizations (`/create-viz`), building interactive HTML dashboards (`/build-dashboard`) and checking an analysis before sharing it (`/validate`). All six commands belong to Data, a plugin listed in the Claude plugin marketplace.